The customer-managed key on a Claude Platform workspace (the Claude API, set up in the Claude Console) has a delayed effect when it is revoked or disabled. If the key had already taken effect, requests to that workspace can keep succeeding for up to an hour. Once that period ends, requests to the workspace fail, and the organization has to go through recovery for a key that has stopped working. Teams using Enterprise Frontier Safeguards (EFS, in beta) on Claude Platform should account for this delay whenever a key changes state.